# Projects, Issues, Runtimes and Sessions

The onboarding guide of `riv2025-long-horizon-coding-agent-demo`, Anthropic's archived and unmaintained demo from AWS re:Invent 2025, describes its app-building agent with a small set of entities. Four of them explain what gets built, who asks for it and where the work runs.

A **project** is a named set of prompts stored under `prompts/{project-name}/`. The `PROJECT_NAME` environment variable chooses which project is active. Only one file, `BUILD_PLAN.md`, is required in a project directory, and `canopy` is the sole project in the repository.

An **issue** is a GitHub issue that stands for a build request. Opening one is not enough to start work, because it becomes eligible only when an authorized approver adds a 🚀 reaction. Its progress is visible in four states: it begins open, receives the `agent-building` label, later receives the `agent-complete` label, and ends closed.

The **AgentCore Runtime** is the container environment that AWS manages. It holds the Docker image and the environment variables, and it is identified by a runtime ID that is set as `AGENT_RUNTIME_ID` in `Makefile.local`. The guide suggests thinking of it as "a managed EC2 that AWS provisions per-request."

A **session** is one run of the agent, and each session is a separate invocation of the runtime. It builds exactly one issue, carries a session ID of 33 characters and lives for up to 8 hours. AWS SSM Parameter Store tracks it at `/claude-code/session-id`.